A sector head would like the value beyond the forecast period to reflect how similar companies trade today, and asks whether that can replace or sit alongside a growth-based estimate.

Task 3 (Valuation Analysis) of the initiating-coverage skill, in Anthropic's anthropics/financial-services repository, offers the exit multiple as its alternative method for terminal value, the value assigned at the end of the projections:

```
Terminal Value = EBITDA(2029) × Exit Multiple
```

EBITDA(2029) is the final projected year's EBITDA, and the exit multiple is the current peer trading median, for example 12-15x EBITDA. The skill's illustration is $800M × 13x = $10,400M.

Perpetuity growth remains the method marked as preferred, but the instruction is "Choose one method or average both." In the skill's examples the two results differ widely, $6,175M for perpetuity growth against $10,400M for the exit multiple.